"One problem, one solution" describes how much a single knowledge base article should cover, and an article that is growing too long should be split. That rule of focus is one of the knowledge base writing best practices in /kb-article, the skill for drafting help articles that ships in the customer-support plugin of Anthropic's knowledge-work-plugins GitHub repository.